List RBAC Role Permissions, a beta Claude API endpoint for Claude Enterprise organizations only, can be called with curl to list the permissions an RBAC Role grants:

```bash
curl https://api.anthropic.com/v1/organizations/rbac_roles/$RBAC_ROLE_ID/permissions \
    -H 'anthropic-version: 2026-10-21' \
    -H "Authorization: Bearer $ANTHROPIC_API_KEY"
```

`$RBAC_ROLE_ID` holds the ID of the role. The key in `$ANTHROPIC_API_KEY` is sent as a Bearer token in the `Authorization` header. The `anthropic-version` header, set here to `2026-10-21`, is optional.